`AsyncAPIResponse` is what the async client of the Anthropic Python SDK, `AsyncAnthropic`, returns from methods called through `.with_raw_response`, the property that exposes raw HTTP responses. Four of its methods must be awaited: `.parse()`, `.read()`, `.text()`, and `.json()`. The synchronous client returns an `APIResponse` from the same calls, and that object keeps the `httpx2.Response` in its `.http_response` attribute.

```python
async def main() -> None:
    response = await client.messages.with_raw_response.create(
        max_tokens=1024,
        messages=[{"role": "user", "content": "Hello, Claude"}],
        model="claude-opus-5-6",
    )
    message = await response.parse()
    print(message.content)
```